A property management company is building an assistant that reads maintenance requests, runs scripts, files tickets in an outside system and calls the company's own scheduling function. The developer wants one place to say which of these actions can go ahead, and has started wrapping each one in hand-written checks.

Claude Managed Agents provides permission policies for this job. A permission policy controls which tool calls can run, and policies reach all three kinds of tools: the agent toolset (`agent_toolset_20260401`), MCP toolsets (the tools of a connected MCP server), and custom tools, which the application runs itself. For the scheduling function, a custom tool, the application still checks each call's outcome before running it. The policies go in the agent's `tools` configuration. Managed Agents is in beta and uses the beta header `managed-agents-2026-04-01`.